**Q: When my RAG pipeline hands Claude a document, that becomes part of its training data, doesn't it?**

That mixes up two different things. Training data is the large corpus of data that a language model was trained on. The context window is the text the model can look back on and reference when it generates new text, serving as its "working memory." Retrieval augmented generation (RAG) uses the second one: an external knowledge base or set of documents is passed into the context window, with the data retrieved at runtime when a query is sent. The point of the technique is to let the model access and use information beyond its training data, which reduces its reliance on memorization.